**What exactly is Glean, and how is it related to Claude?**

Glean is a partner product listed in the Claude Marketplace, where it carries the label "Powered by Claude." The listing describes it as a "context platform for enterprise AI." Its stated purpose is to turn company context into answers and action, and it names two products for doing that. Glean Assistant helps employees find answers and make decisions using company knowledge. Glean Agents use the same context to complete multi-step tasks and take action across connected apps. Claude models supply the reasoning in this arrangement, while Glean supplies the knowledge about the company.